Before rolling a new skill out to her team, a product manager asks a simple question: does it help on average, and what does it cost in time and tokens?

The skill-creator skill in Anthropic's claude-plugins-official repository answers this in `run_summary`, part of the `benchmark.json` file from Benchmark mode. It gives statistical aggregates per configuration. `with_skill` and `without_skill` each contain `pass_rate`, `time_seconds` and `tokens` objects with `mean` and `stddev` fields, and the schema's example adds `min` and `max`. `delta` holds the differences as strings. An excerpt of the example:

```json
"with_skill": {
  "pass_rate": {"mean": 0.85, "stddev": 0.05, "min": 0.80, "max": 0.90}
},
"without_skill": {
  "pass_rate": {"mean": 0.35, "stddev": 0.08, "min": 0.28, "max": 0.45}
},
"delta": {
  "pass_rate": "+0.50",
  "time_seconds": "+13.0",
  "tokens": "+1700"
}
```

She reads `delta` for the gain and the cost, and `stddev` for how much the runs varied.